**How to go from a request to a working sketch with the algorithmic-art skill**

Anthropic's algorithmic-art skill (in the anthropics/skills repository) describes its creative process as a chain: user request, then algorithmic philosophy, then implementation. An algorithmic philosophy is a short written account of the computational approach the art will take. The skill breaks the work into five steps.

1. Interpret the user's intent, asking what aesthetic is being sought.
2. Write the algorithmic philosophy in 4-6 paragraphs.
3. Implement it in code by building an algorithm that expresses the philosophy.
4. Design appropriate parameters, deciding which values should be tunable.
5. Build matching UI controls, such as sliders and inputs, for those parameters.

Steps three to five do not begin from an empty file. The skill makes `templates/viewer.html` the required starting point for every HTML artifact. That file holds the exact structure and the Anthropic branding, and its extensive comments mark which parts to keep and which to swap out.

Following those comments, Claude leaves five things as they are: the layout structure, the sidebar organization, the Anthropic colors and fonts, the seed controls and the action buttons. Claude replaces three things: the p5.js algorithm, the parameter definitions, and the UI controls in the sidebar's Parameters section.

One warning applies throughout. The skill calls the template a starting point, not inspiration. The flow field example is not to be copied; the algorithm is where something unique gets made, shaped by what the philosophy from step two demands. The template's exact UI structure and Anthropic branding, however, stay in place.